**Q: How do I switch off the built-in tracing in the C# Vertex client for Claude? Do I have to change code?**

A code change is optional. The Anthropic C# SDK's Anthropic.Vertex package added native OpenTelemetry tracing in version 0.6.0 (2026-10-14), along with two ways to disable it.

Without touching code, set an environment variable:

```bash
export ANTHROPIC_OPEN_TELEMETRY=false
```

In code, initialize the client with this setting:

```csharp
OpenTelemetry = false
```

Either one disables the SDK's tracing, so choose whichever suits your deployment. The two names are spelled differently: the environment variable is `ANTHROPIC_OPEN_TELEMETRY`, with underscores between the words, while the client setting is `OpenTelemetry`.